At a budget meeting, an engineering manager hears two proposals for a logistics assistant whose token costs exploded after launch: move everything to a weaker model, or cut half of the assistant's features. Neither appeals to him, since the assistant's intelligence is why customers pay.

Anthropic's Claude Cookbook guide "Cost Optimization on the Claude API" argues that neither proposal is the defensible solution. When scaling makes token costs unsustainable, it advises against downgrading models or shrinking the scope of AI use cases. Successful teams instead optimize the architecture around the model to reach the Pareto frontier of intelligence and cost. For the manager, that means working through levers such as prompt caching, input token management, agent-loop efficiency, output token management and the Batch API, keeping the intelligence ceiling while recouping dollars that bring no material gain in product performance.